**Only 20 agent versions come back**

*Question:* My Managed Agents agent on Amazon Bedrock has far more than 20 versions, but when I ask for the list I only ever get 20. Can I just request 500 at once?

*Answer:* You can raise the count, but not to 500. The beta List Agent Versions endpoint on Amazon Bedrock (`GET /anthropic/v1/agents/{agent_id}/versions`) has an optional `limit` query parameter, an int32 number that sets the maximum results per page. Its default is 20, which explains what you see, and its maximum is 100. The largest page you can request looks like this:

```
GET /anthropic/v1/agents/{agent_id}/versions?limit=100
```

Versions beyond that page are reached through pagination, using the `next_page` cursor from the response.